**`view /memories` at the start of a new conversation**

`view /memories` was the first call that Claude Sonnet 4.6 made in the second session of the Claude Cookbook memory tutorial published May 22, 2025. This call to the memory tool, Claude's file-based store for notes that outlast a conversation, listed the directory and revealed one file, `review.md`. Claude followed with `view /memories/review.md` to read the notes saved in the first session. Both calls came before any review of the new Python API client code.

```
Turn 1: Memory tool: view /memories
Turn 2: Memory tool: view /memories/review.md
```